Editing `config.yaml` for the proxy of a Claude Platform MCP tunnel (research preview) calls for a restart with `docker compose restart mcp-proxy`. The `tunnel_domain` setting also has to equal the tunnel's assigned domain, so copy the value exactly from the tunnel detail page before restarting. A skipped restart and a mismatched domain produce the same proxy log line, `no route for host`.